The root script that copies secrets from another secret manager into files for Claude Code's self-hosted Agent Proxy must be owned by root and run from a root service of its own. Don't launch it from the proxy's unit. It runs once at boot, before the proxy starts, and afterwards on a timer. A value that was rotated out or revoked can stay in use for up to one timer interval. It can last longer while fetches keep failing for a reason that means "try again later".